Two freelancers sharing an office have different problems with Claude Code. Dana wants someone to walk her through everyday jobs in order, one step at a time. Tomás already gets work done, but he wants to phrase requests better and set up his projects properly. Anthropic publishes a separate resource for each of them.

Common workflows is the one for Dana, because it gives step-by-step guides for the core tasks. Best practices fits Tomás, because it covers prompting patterns and project setup. It goes further into patterns such as describing the outcome instead of the steps, or giving Claude a way to check its own work. Both resources are among those that the Claude Code prompt library, a page of copy-paste prompts tagged by task and role, draws its patterns from.